**Thinking blocks and edited turns on the 5.2 models**

Thinking blocks, which hold the model's reasoning, become invalid on Claude Fable 5.2 and Claude Mythos 5.2 when an earlier turn is edited. Code that assembles its own `messages` array should therefore only ever add to the end. For Claude Fable 5.2, three practices follow. Fix `system` and `tools` at the start of the session. Let the server do any context trimming. Deliver later changes through `role: "system"` messages, on platforms where mid-conversation system messages are offered.